Self-hosted sandboxes (announced in public beta) and MCP tunnels (announced in research preview) cover two parts of how a Claude Managed Agent works. The sandboxes concern the environment in which the agent executes tools, and the tunnels concern the services it reaches through private Model Context Protocol (MCP) servers. According to Anthropic, the pair means that both of these run within an enterprise's established boundaries.